**Q: We got into the Cyber Verification Program a while back and just hired two more analysts. I'm assuming each new hire means filling out the whole application again?**

That assumption is wrong: reapplying isn't required. Once your organization is approved for Anthropic's Cyber Verification Program (CVP), an admin can add people directly. In Claude Console, the admin adds them to the workspace that has the program. In Claude Enterprise, the admin adds them to the custom role that has it.

Some conditions apply. You can add people only up to your tier's limit, and each person must meet that tier's security requirements. If your tier is Red Team Access or Specialized Access, the additions must also come from the team named in your application.